# Decision guide: which confusion test does `/ip-legal:clearance` apply?

The `/ip-legal:clearance` skill in Anthropic's claude-for-legal repository gives Claude rules for choosing a likelihood-of-confusion framework during a first-pass trademark triage. The output is a set of flags for an attorney, not a clearance opinion.

**Is the jurisdiction the EU or the UK?** The skill points to global appreciation under Art. 8(1)(b) EUTMR for the EU. It says the UK, under TMA 1994 §5(2), follows that approach post-Brexit but with diverging case law, so UK-specific decisions need checking.

**Is it the US?** A multi-factor test applies, and the forum determines which one. Claude picks by where the user plans to enforce, as recorded in the practice profile (the plugin's configuration file for the user's practice). It picks the TTAB if the immediate forum is registration, and otherwise the primary commercial forum. The pick is noted in the output.

| Forum | Test |
|---|---|
| TTAB / Federal Circuit | *In re E. I. du Pont de Nemours & Co.*, 476 F.2d 1357 (C.C.P.A. 1973), 13 factors |
| Second Circuit | *Polaroid Corp. v. Polarad Electronics Corp.*, 287 F.2d 492 (2d Cir. 1961), 8 factors |
| Ninth Circuit | *AMF Inc. v. Sleekcraft Boats*, 599 F.2d 341 (9th Cir. 1979), 8 factors |
| Third Circuit | *Lapp* |
| Sixth Circuit | *Frisch's Restaurants* |
| Seventh Circuit | *Scotch Whisky Association* |

The last three rows are the skill's examples of a general rule: in other circuits, Claude walks through that circuit's named multi-factor test.

**Is it somewhere else?** Claude must never apply US doctrine silently, since the US test would give "a wrong answer that looks right." It says that it lacks the framework and offers three options: search for the applicable standard, route to a trademark specialist in that jurisdiction, or note the jurisdiction as out of scope.